`GET /v1/models`, the request that returns an LLM gateway's model list, has to succeed before users can sign in to the Claude add-in through a gateway that uses `gateway_api_format: anthropic`. If it fails, sign-in stops with an error. An IT team troubleshooting Claude for Outlook, the add-in for Microsoft Outlook, on such a gateway should therefore repair a failing `GET /v1/models` first.